`.workspace_id("wrkspc_...")` in the Claude API Rust SDK (beta) names the workspace on a request's params. When your API key isn't scoped to one workspace, set it on each request. The alternative is a client built with the `anthropic-workspace-id` default header:

```rust
let client = anthropic::ClientBuilder::from_env()
    .default_header("anthropic-workspace-id", id)
    .build()?;
```

That header is refused by the Admin API.